Claude in Chrome is best pointed at one section first when a Google Drive is very large. A single folder, just the Downloads folder, or just the files from the past year all make reasonable starting points. The smaller run shows how the browser extension organizes files, and the user can then expand the task until it covers the whole Drive.